**Q: I ran `events/list` with the MCP Inspector CLI and got `events_unsupported` right away. The server logs show no events request at all. What's wrong?**

Either the server doesn't advertise the Events extension (`io.modelcontextprotocol/events`), or you connected on a legacy protocol. The extension exists only on the 2026-07-28 MCP protocol and later, so both `events/list` and `events/poll` need a modern connection. Pass `--protocol-era modern`, or use a catalog entry that sets `protocolEra: "modern"`:

```bash
mcp-inspector --cli https://example.com/mcp --protocol-era modern --method events/list
```

The empty logs are expected. In both failure cases the CLI exits `1` with code `events_unsupported` without sending anything. If you're already on the modern era and still see the error, the server isn't advertising the extension.